**Ruby: my stream was refused before a single token of output, and no fallback ran**

*I assumed that's the easiest case to retry, since nothing has been shown yet. I'm on `Anthropic::BetaRefusalFallbackMiddleware`.*

See whether the refusal had a credit token, which the middleware sends along with a retry. For a streamed refusal with no token and no output yet, the client-side fallback middleware (beta) behaves differently across the Claude SDKs:

| SDK | Result |
| --- | --- |
| Python, Go, PHP | Retried |
| TypeScript, C#, Java, Ruby | Returned to your code |

What you saw is the expected Ruby behavior. If you set `betas` to an empty list, the default `fallback-credit-2026-07-01` isn't sent and refusals have no token, so Ruby returns your streamed refusals. Non-streaming requests are different: the middleware retries every refusal, with or without a token.